**True or false: five claims about operating risk detection**

Each statement concerns risk detection, the feature of self-hosted Claude Managed Agents that reviews agents' sessions for risks.

**1. "Any Claude model at our inference provider will do."**
False. The feature requires Claude Haiku 5.5, and the server's inference credential must be able to call `claude-haiku-5-5`.

**2. "Email alerts arrive with no further setup."**
False. To get email alerts, email has to be set up on the server first.

**3. "We can change the set of reviewed agents after turning the feature on."**
True. Go to the **Risk detection** page in the console, click **More actions** (⋯), and choose **Select agents**.

**4. "Clicking Turn off risk detection also disables the feature on the server."**
False. That command, found under **More actions** on the **Risk detection** page, stops the checks. Turning the feature off on the server is done separately, by setting `serve: false` under `risk_detection` in the settings file and applying the change. Before taking that step, resume any paused agents that should run again, because the console can't resume them afterward.

**5. "On Docker Compose, the settings file always has the final word on `serve`."**
False. A `CMA_RISK_DETECTION__SERVE` line in `.env` overrides the value in the settings file. To turn risk detection off on such a server, delete that line and follow the Docker Compose restart step.